Fatima, who writes lab-equipment software at a university, has just finished setting up C# support for Claude Code on a new laptop. She is searching for a switch or command to turn it on and cannot find one.

With the C# LSP plugin, the support begins automatically. Once both the plugin and the csharp-ls language server are installed, Claude Code provides enhanced C# support on its own. Fatima opens a C# project and starts coding. As she works she gets intelligent completions, inline diagnostics and quick-fix suggestions. The conditions to confirm are the installation ones: the plugin is present, csharp-ls has been installed through `dotnet tool install --global csharp-ls` or `brew install csharp-ls`, and the laptop has .NET SDK 6.0 or later, which C# LSP requires.